**`/rc:create-product`**

`/rc:create-product` is a slash command provided by the RevenueCat plugin for Claude Code, which manages a RevenueCat in-app purchase backend. The command guides the user through creating one of three product types: subscriptions, consumables, or one-time purchases. As an example, this invocation creates a monthly subscription:

```
/rc:create-product subscription monthly
```